Someone who wants to check a Coinbase balance, review portfolios, look back at past orders or see fees can do so from within Claude. Product lookups and market prices are available there too. These views come from the Coinbase connector, which appears in the Claude marketplace on claude.com and gives read-only access to a user's Coinbase account.